Skills, formally Agent Skills, supply Claude with domain-specific expertise in three forms: workflows, context and best practices. They are filesystem-based, meaning that they exist as files Claude can reach, and they are reusable, so one Skill serves many tasks. The effect is that a general-purpose agent becomes a specialist. An agent running on claude-opus-5, given a Skill about financial modeling, gains that field's workflows and recommended practices.